Two teams at a game studio, infrastructure and live operations, each run their own tracing backend. Marco, the administrator, notices that spans from one Claude workspace show up in both, and he suspects a duplicated delivery.

What he sees follows from how telemetry destinations work in the Claude API (beta). A telemetry destination, returned as a `BetaTelemetryDestination` object whose `type` is `telemetry_destination`, is an OpenTelemetry destination owned by an organization. It consists of four things: an OTLP/HTTP endpoint, the request headers sent with every delivery, what the exported spans contain, and the workspaces it covers. A workspace's spans go to every enabled destination that covers that workspace, so two enabled destinations covering it both receive them.

If Marco wants only one backend to get those spans, he can change the other destination's `workspaces` or `state` with `POST /v1/organizations/telemetry_destinations/{destination_id}`.